**I'm going through the Titan Email plugin's tool list before enabling it. Which tools cover searching and reading mail?**

Ten tools in the Titan Email plugin, listed in the Claude marketplace and built on Titan MCP, relate to finding and reading mail. Two are search tools: `searchMsgs` and `searchThreads`. Three concern message bodies and threads: `getMsgBody`, `getThreads` and `getThreadMsgs`. Folders have `getFolders` and `getFolderMsgs`, and labels have `getLabels`, `getLabelMsgs` and `getLabelThreads`. These match the listing's description of Claude searching email, opening messages and threads, and browsing folders and labels in a Titan business email account.